# How to Align Okta SCIM and SSO Email Mappings for Claude

Use this procedure when a Claude Enterprise plan or a Console organization provisions accounts through Okta SCIM and single sign-on (SSO) sends a different email than SCIM did. The safest fix points both sides at `user.email`, which holds the canonical email address in Okta. Verify that the field is populated for everyone.

**Change both mappings**

1. In Provisioning → To App → Attribute Mappings, set the source of `email` (or `userName`) to `user.email`.
2. For SAML, set the email attribute to `user.email` in Sign On → SAML Settings → Attribute Statements.
3. For OIDC, map the email claim to `user.email` in Sign On → OpenID Connect ID Token → Claims.
4. Click "Save."

The SCIM side and the SSO side both need the update, and admins commonly change one and forget the other. If your organization runs separate OIDC and SAML Okta apps for Claude, align the attributes in both apps.

**Force a full re-sync**

An incremental sync leaves existing records unchanged after a mapping edit. Click "Force Sync" in Provisioning → To App to re-evaluate everyone assigned. For specific people, use Provisioning → Push Users, select them, and choose Push Now. Look for provisioning errors in Reports → System Log, and hold off on login retries until the updated emails appear in the provisioning logs.

**Verify**

After any cleanup, sample some provisioned people and confirm that their email in the provisioning log matches the format SSO sends. Ask an affected person to clear browser cookies for claude.ai and log in through SSO. They should arrive in your organization's workspace without error. If login still fails, look for rogue free organizations or ghost accounts, which are seats provisioned under the wrong email.